A hospital research administrator in Ohio is reviewing a draft protocol and asks what participants sign to let their health details be used and shared. For US studies, Section 10.3 (Confidentiality and Privacy) of Anthropic's clinical-trial-protocol skill, in the anthropics/healthcare repository, has participants sign a HIPAA Authorization for the use and disclosure of Protected Health Information (PHI).

The authorization covers four things: use of PHI for research, disclosure to the sponsor, disclosure to regulatory authorities, and disclosure for safety reporting. It also specifies the types of PHI to be used, who may use or disclose it, the purpose, the expiration or a statement that there is no expiration, and the participant's right to revoke. The skill applies this HIPAA text only if the study is a US study.